Order and content inside your reply decide whether the Claude API keeps an assistant turn open. Consider a response in which Claude directly requested `web_fetch`, a server tool, next to one of your own tools, so the fetch was put off. Replying with your results alone lets the API run the fetch. Replying with the results followed by a text block declares the turn finished while the fetch still has no result. The API rejects that second request with a 400 `invalid_request_error`.